`try_next()` reads the next event from a message stream in the Claude API Rust SDK. It is awaited and followed by `?`, which propagates an error, and the result is `Some(event)` while events remain. The usual form is a `while let` loop that runs its body once per event and ends when the stream has no more to deliver. The stream variable is declared with `let mut`.

```rust
let mut stream = client.messages().create_stream(params).accumulate().await?;
while let Some(event) = stream.try_next().await? {
    if let Some(text) = event.text_delta() {
        print!("{text}");
    }
}
```